**Q: I assumed Anthropic scans every skill that comes from any MCP server. Is that right?**

No, scanning covers two cases. Anthropic scans skills served over MCP (through the Skills extension) from directory connectors, and from custom connectors in Enterprise organizations that have security scanning turned on.

For a custom connector outside that Enterprise case, Claude skips the limits on scanned skills, and Claude Code skips them for a server you add directly, such as with `claude mcp add`.

When your skills are scanned, Claude can't load a new version until the scan finishes, and the scan can block it. Scanned skills must also return all listed files in less than 55 seconds in total, leave out archives, compiled or minified code, and system files, and stay within the path limits.